# Recipe: one coding agent, two kinds of text and a publish URL (C#)

This recipe is for a coding agent that uses async tools on the Claude Messages API, where slow calls get a `"running"` result first and their outcome later. The agent reads issue comments from outsiders, edits source files and publishes packages.

**Issue comments: label and escape.** Third-party text gets a note about its origin, added by code, in the result that carries it. An email tool would say, for instance, that the text is the body of an email from an outside sender. Each `<` turns into `&lt;` and each `>` into `&gt;`.

```csharp
static string WrapComment(string body) =>
    "This is an issue comment written by an outside user.\n" +
    body.Replace("<", "&lt;").Replace(">", "&gt;");
```

**Source files: leave the brackets alone.** Claude must see code that it edits exactly, so a line such as `List<string> names` is passed on unescaped. Labeling and escaping reduce the chance of prompt injection, in which planted text redirects Claude, but they don't eliminate it.

**The publish URL: never straight from the call.** A URL, like a payee or an address, shouldn't be used just as Claude supplied it. One option is a tool that takes an ID, with the code looking up the URL. The other is a check against a list that the application maintains:

```csharp
static bool IsAllowedFeed(string url, ISet<string> knownFeeds) =>
    knownFeeds.Contains(url);
```

The publish handler refuses any URL for which `IsAllowedFeed` returns false. Tool output can't add an entry to `knownFeeds`, though it may influence which listed feed Claude selects and when.